`atlassian` is an example of a normalized connector name in the Claude Enterprise Analytics API. The connector usage endpoint, which breaks down connector adoption for a Claude Enterprise organization, normalizes names across sources. All three of these variants are reported under the one name:

```
Atlassian MCP server  ->  atlassian
mcp-atlassian         ->  atlassian
atlassian_MCP         ->  atlassian
```